A dashboard showing a Claude Console organization's token usage and cost gets those figures from the Usage and Cost Analytics API, and a panel about Claude Code productivity gets its data from the Claude Code Analytics API. Usage and cost can also be reported through the similarly named Usage and Cost API, which is marked legacy. The credential that can call each of these is a Console Admin API key.